**We only publish `openid-configuration`. Is that a blocker?**

*Our identity provider has no `oauth-authorization-server` document at all. Can we still do split metadata for an MCP tunnel in Claude Enterprise?*

Yes. Split metadata means editing the authorization server's document so that it lists a tunnel hostname for Claude and a reachable hostname for browsers, and the file depends on your server:

* The usual file is `/.well-known/oauth-authorization-server`.
* For a server that publishes only `/.well-known/openid-configuration`, edit that document instead.
* When the new `issuer` has a path, such as `/realms/example`, edit `/.well-known/oauth-authorization-server/realms/example`.

The second case fits you, provided that your new `issuer` has no path. Check that first, because a path changes the location to the third one.